`strict: true` is the structured outputs setting on a tool definition in the Claude API. Tools that set it are not supported with programmatic tool calling, the feature in which Claude writes code that calls your tools from a code execution container. Programmatic tool calling requires the code execution tool at version `code_execution_20260120` or later, and structured outputs is one of its listed feature incompatibilities.